**Is Claude Code only useful once I'm actually writing code?**

*I've been treating it as a code generator I open when I need a function written. Am I missing something?*

You're using only part of it. Claude Code is designed to be a coding partner across the whole life of a project, not just a tool that writes code. It can help at every step of software development, from initial setup through deployment and ongoing maintenance. Its work spans five project stages: Discover, Design, Build, Deploy, and Support and Scale. That means you can bring it in before the first function is written and keep using it after the software ships, instead of opening it only for the Build stage.